Sending an email, changing a database or performing a financial transaction has effects outside the conversation, so a Claude API tool that does such work needs two safeguards: validation of its inputs, and human approval for destructive operations. These checks are needed because the beta SDK tool runner calls a tool's function on its own as soon as Claude asks for that tool.